For less motion on screen during a Claude Security scan, set `CLAUDE_SECURITY_REDUCED_MOTION=1`. Color can be switched off with `NO_COLOR=1`, or fixed with `FORCE_COLOR`, where `1` gives 16 colors, `2` gives 256 colors and `3` gives full color. Output limited to ASCII characters comes from `LC_ALL=C`. Icons are enabled by the `--nerd-fonts` option, provided that the terminal uses a Nerd Font. Each of these settings applies to the full-screen view run as `claude-security --tui`.